To learn whether a Slack channel's Claude Tag model comes from the channel, its workspace or the Slack defaults, read the channel with `include_inherited` set to `true`. The response names the level that sets each value, or shows `{"type": "default"}` when none does. A stored-values read can only point to the object itself, with `null` for unset settings. Instructions follow a different rule. The Claude Tag API (beta, Claude Enterprise only) always returns this information on channels and workspaces in `sources`, spelled `Sources` in C# and Go.